**Half of our Claude Managed Agents configs say `"version": "latest"` on skills and half leave it off. Are they behaving differently?**

They're equivalent. In an agent's `skills` array, `version` is optional, and omitting it means `"latest"`. These two entries ask for the same thing:

```json
{"type": "custom", "skill_id": "skill_abc123"}
{"type": "custom", "skill_id": "skill_abc123", "version": "latest"}
```

The rule applies to both kinds of reference: `"custom"` skills that your organization created through the Skills API, and `"anthropic"` pre-built skills such as `"pptx"`. The field isn't reserved for custom skills. A real difference appears only when an entry supplies a specific version number, which is the other accepted value and selects that version instead of the latest.